Launch Radar is a managed-agent template in Anthropic's claude-for-legal GitHub repository that scans a product team's launch tracker (Jira, Linear or Asana) for launches likely to need legal review. According to its README, the template supplies four things. The first is a working manifest, meaning the deploy configuration for a Claude Managed Agent. The second is a security-tiered pipeline. The third is a memo that cites every launch back to its tracker URL. The fourth is a handoff path to the full `launch-review` skill, for launches that need a complete legal review memo.